**An allow list will not let grading check a URL**

A developer whose agent cites pages from `example.com` might add that domain to `allowed_domains` in the hope that grading can open the same links. The list affects the agent's web tools only, so it has no such effect. In the Claude Managed Agents beta, leaving the tools unrestricted does not help either. Regardless of domain lists or other web tool settings, `web_search` and `web_fetch` are both absent for the grader in outcome-driven sessions.